After listening to a quarterly call, a senior analyst changes his view of a company. A routine refresh of the numbers is no longer enough, and he wants the valuation rebuilt around the new thesis. He asks the platform team how the post-earnings agent passes that job along.

The Earnings Reviewer managed-agent template in Anthropic's `anthropics/financial-services` repository uses a handoff. To rebuild a DCF (discounted cash flow model) after an earnings-driven thesis change, it emits a `handoff_request` for `model-builder`. The repository's `scripts/orchestrate.py` then routes that request as a new steering event, which is the kind of instruction that tells a deployed agent what to work on. The rebuild is thus requested from `model-builder`, with the script carrying the request across.